Most staff at an agency reach Claude for Government without trouble, but one engineer's test tool gets HTTP 400 on every call. His tool sends its own list of approved accounts with each request, and the agency's gateway adds its list on top.

The list travels in the `Anthropic-Allowed-Tenant-Ids` header, which powers Claude for Government's tenant restriction by naming the tenants reachable from a network. A request that carries more than one `Anthropic-Allowed-Tenant-Ids` header is rejected with HTTP 400 and the error code `tenant_restriction_header_invalid`.

The gateway should remove any copy of the header arriving from the client and then set a single one of its own, using a "set" or "overwrite" action rather than "append" or "add". An append-only rule is easy to miss because ordinary traffic still works, and depending on how the appliance merges values it can also let a client bypass the restriction.